**Lab exercise: run the release client three times and compare**

*Setup.* You have the Python client from the async tools tutorial for Claude Managed Agents (beta, header `managed-agents-2026-04-01`). It asks a `claude-opus-5-6` agent to deploy a branch through a custom tool named `deploy`, runs that tool in the background, and requests a release note while the tool runs. Deployment is simulated by this function:

```python
def run_deploy(tool_input: dict[str, object]) -> str:
    time.sleep(2)
    if "branch" not in tool_input:
        raise ValueError("branch is required")
    return "Deployed to staging."
```

*Task 1. Run the program and label the parts of its output.*
The agent's messages come first. They usually contain the release note draft and the outcome of the deploy. A single `Session idle:` line follows them.

*Task 2. Decide whether the turn has ended.*
Look at the bottom line rather than at the agent's prose. This line means that the turn is over:

```text
Session idle: end_turn
```

*Task 3. Do a second run and place the two outputs side by side.*
Differences are expected. The agent's wording changes between runs, and so does the order of its messages. Two transcripts that disagree in text or sequence do not show that you assembled the program incorrectly.

*Task 4. Give the draft a chance to print before the deploy result.*
Change `time.sleep(2)` to `time.sleep(60)`. Create a new session with async tools turned on, put its ID (which starts with `sesn_`) in the program's `session_id` variable, and run the program again. The longer sleep gives the draft time to arrive first.

*To record.* For each run, write down which message appeared first, whether both the draft and the deploy outcome were present, and the stop reason printed on the final line.